The second model's recommendations in a bakery chain's menu-costing tool occasionally end mid-sentence. The developer tried spotting this by testing whether the last character is a period, which flags lists and numbers by mistake.

The advisor tool in the beta Claude Messages API states why its output ended. Inside an `advisor_tool_result` content block, both `advisor_result` and `advisor_redacted_result` have a `stop_reason`, a string or null. It is the stop reason of the advisor sub-inference, meaning the advisor model's own run, and it uses the same values as the top-level message `stop_reason`. On an `advisor_result`, the value `max_tokens` means that the output was truncated, either at the tool's `max_tokens` value or at the advisor model's policy cap. In Python, on the parsed block:

```python
c = block["content"]
if c["type"] == "advisor_result" and c["stop_reason"] == "max_tokens":
    print("Advisor output was truncated")
```